A platform engineer named Dmitri is building a nightly job that checks whether his company's scheduled Claude agents started. The job has an AWS access key, secret key and session token, but no Anthropic API key, and he is about to request one.

For Claude Platform on AWS, the credentials he has are the ones the call uses. A curl request to List Deployment Runs, the Managed Agents beta endpoint that lists each firing of a deployment, authenticates with AWS SigV4 request signing instead of an Anthropic API key:

```bash
curl https://aws-external-anthropic.$AWS_REGION.api.aws/v1/deployment_runs \
    -H 'anthropic-version: 2026-10-21' \
    -H 'anthropic-beta: managed-agents-2026-04-01' \
    --aws-sigv4 "aws:amz:$AWS_REGION:aws-external-anthropic" \
    --user "$AWS_ACCESS_KEY_ID:$AWS_SECRET_ACCESS_KEY" \
    -H "x-amz-security-token: $AWS_SESSION_TOKEN" \
    -H "anthropic-workspace-id: $ANTHROPIC_AWS_WORKSPACE_ID"
```

`--aws-sigv4` names the region and `aws-external-anthropic`, `--user` supplies the key pair, and the `x-amz-security-token` header carries the session token.